A biostatistician helping to draft a diabetes study has two questions. What does one particular earlier study measure, and what do studies in this disease usually measure? He has been opening records one at a time and tallying by hand.

Both questions suit `analyze_endpoints`, a tool of the ClinicalTrials.gov connector for Claude that compares endpoints, meaning trials' outcome measures. It works in two modes. Single-trial analysis returns all endpoints for one NCT ID, the identifier of a specific trial. Aggregate analysis identifies common endpoint patterns across multiple trials in a therapeutic area. The tool is meant for protocol design benchmarking and for understanding the standard measures in a disease area.

For the first question he gives Claude the NCT ID and asks for its endpoints. For the second he asks: "What are the most common primary endpoints used in Phase 3 diabetes trials?"